**Q: Writing my own type definitions for Claude Managed Agents events. What are the refusal schemas called? Searching the `messages` reference got me the wrong ones.**

Look under `beta/sessions/events` in the Claude API reference. Two Managed Agents refusal types are defined there:

- `beta_managed_agents_session_refusal`
- `beta_managed_agents_session_refusal_stop_details`

What you found under `messages` was probably `refusal_stop_details`, which belongs to the Messages API. The Managed Agents types sit under a `beta/` path and carry a `beta_` prefix.

When you model the `session.status_idle` event, which reports a refused turn, allow `stop_details` to be `null`, as it is on every turn that wasn't refused. Read both `stop_reason.type` and `stop_details.type`, since either can be the only one set to `refusal`.